**I pay Anthropic directly for Claude Max, not through an app store. Do I need to cancel before moving to my company's workspace, and do I lose the rest of the month?**

You don't need to cancel, and the unused time is refunded. When you migrate a personal Claude account to a Team or Enterprise organization, a Pro, Max, or Ultra subscription bought directly from Anthropic (not through a mobile app) is canceled automatically as part of the move. You receive a prorated refund.

The refund is issued about 24 hours after the plan is canceled. Depending on your bank, it can take several more business days to show on your statement. Subscriptions bought through Google Play or the Apple App Store are handled differently.